**What does the Claude API send back after I revoke a key?**

I'm writing a response parser. Empty body, or something with fields?

**Answer:** A successful (200) call to `POST /v1/organizations/api_keys/{api_key_id}/revoke`, the Claude API's Revoke API Key endpoint, returns an `APIKey` object. The sample response has eleven top-level fields: `id`, `created_at`, `created_by`, `expires_at`, `key_type`, `name`, `partial_key_hint`, `principal`, `scope`, `status` and `type`, which has the value `"api_key"`. An excerpt:

```json
{
  "id": "apikey_01BcDeFgHjKmNpQrStUvWxYz",
  "created_at": "2024-10-30T23:58:27.427722Z",
  "key_type": "user",
  "name": "Developer Key",
  "partial_key_hint": "sk-ant-api03-R2D...igAA",
  "type": "api_key"
}
```

In the sample, `created_by`, `principal` and `scope` are nested objects. Revoking a key changes its `status` to `archived`, and the revocation is permanent, so test your parser with a key you no longer need.